**My plan is to have our service read the `whsec_` value from the Claude Admin API at startup by getting the webhook endpoint. Any problem?**

That won't work, because getting or listing an endpoint doesn't return it. In organization webhooks (beta, Claude API), `signing_secret` is a `whsec_`-prefixed secret created together with the endpoint, and only two responses include it: the one that creates the endpoint and the one that replaces the secret. Capture it from that response, store it securely, and have your service load it from there. You use it to verify each event's signature, with any Standard Webhooks library, before trusting the event. Replacing the secret takes an Admin API key, or another accepted credential whose account has the `admin` role.